**Q: New to Claude Managed Agents. I'm building my second agent. Do I have to define a new sandbox for it too?**

Not necessarily. In Claude Managed Agents, the sandbox configuration is called an environment, and environments are shared across agents. The agent config (tools, skills, model, system prompt) and the environment config are separate, reusable pieces, and each run that uses them is a session.

Check for an existing environment before creating another one. If the one you already have suits the new job, use it for the second agent as well. The main thing to verify is its networking setting: every external host that the new agent needs has to be reachable under it. A session still gets its own container when Anthropic hosts the sandbox, since one is provisioned per session.